**I've got a self-hosted Claude Managed Agents server on my laptop and another on an internal host without TLS. Can I log in to both over `http://`?**

Only the one on your laptop qualifies. `cma-server-admin login` requires an `https://` server URL, with one exception: `http://` is allowed when the host is `localhost`, `127.0.0.1`, or `::1`. An internal hostname isn't on that list, so `http://cma.example.com` doesn't meet the rule, while both of these do:

```bash
./cma-server-admin login https://cma.example.com
./cma-server-admin login http://localhost
```

The internal server needs an `https://` URL before developers can use terminal login with it. Whichever URL you log in with, set `ANTHROPIC_BASE_URL` to that same URL in the terminal where you run the `ant` CLI.